An invoice-reconciliation service records what each agent run consumed, but it reads the numbers seconds after starting the run, and they come out far too small. In Claude Managed Agents (beta on the Claude API and Claude Platform on AWS), the session object's `usage` field is cumulative, so fetch the session after it goes idle to get the latest totals:

```json
{
  "id": "sesn_01...",
  "status": "idle",
  "usage": {
    "input_tokens": 5000,
    "output_tokens": 3200,
    "cache_read_input_tokens": 20000,
    "cache_creation": {
      "ephemeral_5m_input_tokens": 2000,
      "ephemeral_1h_input_tokens": 0
    },
    "list_cost": {
      "amount": "187",
      "currency": "USD"
    },
    "active_seconds": 342.5,
    "server_tool_use": {
      "web_search_requests": 3,
      "web_fetch_requests": 0
    }
  }
}
```

That single object covers token counts (input, output, cache reads, and cache creation), the tracked list cost, active time, and server tool use. The service needs only to wait for `"status": "idle"` and then store the object.